**Q: Can I actually see the browser while the Browser Toolset Quickstart runs? And where do I choose the model and the Chrome binary?**

Environment variables control all three in the Browser Toolset Quickstart (anthropics/claude-quickstarts). Set `HEADLESS` to `0` to watch the browser:

```bash
HEADLESS=0 python run.py "Open example.com and tell me the heading"
```

Chromium then opens with two tabs. One is its own blank start-up tab, and the other is the tab that the example driver works in. `MODEL` sets the model to run, and `CHROME_PATH` selects a specific Chromium binary.